**`cache_miss_reason` outcomes at a glance**

`cache_miss_reason` is part of the `diagnostics` result returned by cache diagnostics, the opt-in Claude API feature that compares consecutive requests server-side on platforms that have it. On later turns, `diagnostics.cache_miss_reason.type` names the area of divergence: model, system, tools or message history. A result of `unavailable` means no comparison was made. A result of `{"cache_miss_reason": null}` means the comparison wasn't ready, and the next turn is the place to look.